**Tool results and thinking bundled into one message**

*Agent loop on the Claude API. After each tool call I append the response's blocks plus my tool output as a single `user` message. It fails once thinking shows up. Why?*

Your bundle carries a thinking block into a `user` message, and the Claude API allows thinking blocks only in `assistant` messages. The result is a 400 `invalid_request_error`:

```text
messages.{i}.content: thinking blocks may only be in `assistant` messages
```

Move the block back to the assistant message that it came from. In your loop, that means appending Claude's response as its own `assistant` turn, exactly as it was returned, and keeping its blocks out of the `user` message that you write afterward.